If the status isn't `healthy` in `docker compose ps cma-server` after an email change, the place to look is `docker compose logs migrate cma-server`. That check follows the restart of a self-hosted Claude Managed Agents server on Docker Compose, which has two preconditions. The terminal must be free of proxy variables and of `ANTHROPIC_`, `CMA_` and `SSL_CERT_` variables, and you must reuse the `-f` options or `COMPOSE_FILE` value from when the stack was started. The restart itself, which fails a running check, is:

```bash
docker compose up -d --force-recreate cma-server
```